An advisor tool request on the Claude API (beta) names two models in two places. The request's top-level model is called the executor. The model written on the tool definition is called the advisor. One rule links them: the advisor must be >= the executor. When the pair breaks that rule, the API does not accept the request and returns a 400 error.